**`memory_toolset_20261030` (Managed Agents on Amazon Bedrock)**

`memory_toolset_20261030` is the `type` of the memory toolset, an entry in the `tools` array of a Claude Managed Agents agent on Amazon Bedrock (beta). It gives the agent the memory tools, through which it reads and writes the memory stores attached to its session. An entry that contains only `type` enables every memory tool with the `always_allow` permission policy.

```json
{
  "tools": [
    {"type": "memory_toolset_20261030"}
  ]
}
```